A secure-coding course has a Python help bot where students ask about memory bugs. Replies should be quick, and when the first model declines a question, another should answer without hand-written retry code.

Client-side fallback fits: `BetaRefusalFallbackMiddleware` in the Anthropic Python SDK retries a refused request on a model that the developer lists. Because the request uses fast mode, the entry sets `speed` to `None`, which removes `speed` from the retry.

```python
from anthropic import Anthropic, BetaRefusalFallbackMiddleware

client = Anthropic(
    middleware=[
        BetaRefusalFallbackMiddleware([{"model": "claude-opus-4-8", "speed": None}]),
    ],
)

response = client.beta.messages.create(
    model="claude-opus-5-5",
    max_tokens=1024,
    speed="fast",
    messages=[{"role": "user", "content": "How do I prevent buffer overflows in C?"}],
)
print("Served by", response.model)
```

The question goes first to Claude Opus 5.5 at fast speed. If it is refused, Claude Opus 4.8 receives it at standard speed, and `response.model` shows which model served the reply.